Daniel writes a script that gathers report operations from Zoom's OpenAPI document by matching a shared prefix in their IDs, and he ends up with four results when the plugin's inventory counts five. The missing one gets webhook logs. In the Zoom Video SDK API it is `GET /videosdk/report/webhook_logs`, and its operation ID is `getWebhookLogs`. It is the only operation under the Video SDK Reports tag whose ID does not begin with `vsdkReport`; the other four are `vsdkReportCloudRecording`, `vsdkReportDaily`, `vsdkReportOperationLogs` and `vsdkReportTelephone`.

```
GET https://api.zoom.us/v2/videosdk/report/webhook_logs
```

All five paths share `/videosdk/report/`, as the endpoint inventory in the partner-built Zoom plugin for Claude shows, so Daniel can match on the path or the tag instead of the ID and collect the full set.